A market researcher in a pilot group asks Claude for recent news on a competitor and can't get a lookup to run. His admin wonders what was missed.

In Claude Desktop on 3P, which sends inference through a third-party provider, web search depends on that provider. Google Cloud and Microsoft Foundry support native search. On Google Cloud, an organization policy turns it off by default, so the admin allows it there first. Amazon Bedrock has no native search, so the admin adds a search provider, and that provider's host must be reachable through the company's firewall and proxy.

Before rollout, the admin should test web search on each operating system and on each network people work from, such as the office and home.